Cost, latency and results can all shift with no error after a move from Claude Opus 5.5 to Claude Fable 5.2. One cause is a changed default: requests that specify no effort level ran at `medium` on Claude Opus 5.5 and run at `high` on Claude Fable 5.2. The remedy is to state the level in the `effort` parameter and repeat the effort sweep, comparing levels on your own evaluations.